Workflows built with the Claude API require more upfront planning and design work than agents do. A workflow is a predefined series of calls to Claude, used when the developer knows the exact sequence of steps for a task. An agent instead gives Claude a set of basic tools and expects Claude to formulate the plan. The extra preparation is one of the downsides of choosing a workflow.